Running one of Risotto's automation tools from Claude relies on `execute_tool`, and seeing which automation tools exist relies on `list_tools`. These two tools, one for listing and one for execution, are supplied by the Risotto plugin, which is published in the Claude marketplace alongside its ticket, knowledge, user and runbook tools.